Developers who want to pull meeting summaries, transcripts or other AI-powered features out of Zoom AI Companion can find guidance in Anthropic's GitHub repository `anthropics/knowledge-work-plugins`. Its partner-built Zoom plugin, which helps Claude plan, build and debug Zoom integrations, carries a use-case document on exactly this topic among its general skills. That document is titled "AI Companion Integration".